An instruction to check one's numbers has a weakness: when it is skipped, no one can tell. The Claude for Manufacturing plugin in Anthropic's claude-plugins-official repository answers this by turning the check into something visible in the output. A person reading a report can test its numbers against a table that code generated, with no need to run the analysis again. That table, demanded by the plugin's `computed-figures.md` from each run that reports a number, is the figures block.